**Can someone show one complete Python call for a Claude Managed Agents schedule? I keep guessing parameter names and getting them wrong.**

With the Python SDK, call `client.beta.deployments.create`. This assumes `agent` and `environment` objects already exist:

```python
deployment = client.beta.deployments.create(
    name="Weekly compliance scan",
    agent=agent.id,
    environment_id=environment.id,
    initial_events=[
        {
            "type": "user.message",
            "content": [{"type": "text", "text": "Run the weekly compliance scan."}],
        },
    ],
    schedule={
        "type": "cron",
        "expression": "0 20 * * 5",
        "timezone": "America/New_York",
    },
)
```

Watch the asymmetry in naming: the agent's ID goes in `agent`, while the environment's goes in `environment_id`. The `initial_events` list holds the message that starts each session's work. The expression `0 20 * * 5` means minute 0, hour 20, day-of-week 5, read in New York time. Scheduled deployments are in beta, and the method sits under `client.beta`.